**Q: My load balancer targets the self-hosted Claude Managed Agents server pods directly, skipping the Kubernetes Service. I planned to health-check `/cma-server/healthz`. Is that enough?**

Use `/cma-server/readyz` for this. Traffic must go only to servers that are ready. The `cma-server` Service takes care of that already, so a load balancer or ingress that goes through the Service needs nothing more for readiness. One that reaches the pods directly has to do the work itself: probe `/cma-server/readyz` on every pod, and skip any pod that returns `503`.

The `healthz` path is the one for checking your TLS setup from outside the cluster, where `curl -s https://<host>/cma-server/healthz` returns `{"status":"ok"}`.